"The upgrade command finished, so are we back online?" An engineer at an online furniture shop has just swapped the leaked credential that links Claude to the inventory servers, and wants a dependable signal before telling the support team.

On a Helm install of a Claude Enterprise MCP tunnel, pod readiness is that signal: a Ready pod is connected to Anthropic. After applying a change to the connect token, the credential the cluster uses to connect, the engineer waits for two conditions. No old pod may be left, and each new pod must be Ready. The same wait applies whether the engineer pointed `tunnel.connectTokenSecret` at a new Kubernetes Secret or changed `tunnel.tokenVersion` because a secrets tool writes the token.